To keep requests short, Ignacio's warehouse assistant starts a brand-new message list after running a function and puts nothing in it except the function's output. He is using Claude on Google Cloud's Vertex AI from Python and figures the earlier turns have already served their purpose.

Tool use with Claude requires more than that. The follow-up request must include the complete conversation history plus the new tool result block, which is the structure carrying the function's output. The history includes the user's question and the tool use block in which Claude asked for the call. Once those turns are in `messages`, Ignacio adds the result to that same list:

```python
messages.append({
    "role": "user",
    "content": [{
        "type": "tool_result",
        "tool_use_id": response.content[1].id,
        "content": result,
        "is_error": False
    }]
})
```

He sends the whole list, along with the tool schema that describes his function.